A scheduled deployment in Claude Managed Agents runs sessions according to a cron schedule. Support for scheduled deployments was announced on June 9, 2026. The developer does not have to build or operate a scheduler for those sessions, so a recurring job such as a Monday-morning report from an agent can rely on the cron schedule instead of separate scheduling infrastructure.